Priya maintains a desktop assistant that connects to outside services, and she has been hard-coding a list of actions for each service. Every time a service adds an action, she edits her app by hand. The Model Context Protocol (MCP) removes that chore. In the 2026-07-28 schema, a server describes each callable action as a `Tool` object, which is the definition of a tool the client can call. Her client sends a `tools/list` request, and the server's result carries those definitions in its `tools` array:

```json
{
  "resultType": "complete",
  "tools": [
    {
      "name": "calculate_sum",
      "description": "Add two numbers",
      "inputSchema": {
        "type": "object",
        "properties": {
          "a": { "type": "number" },
          "b": { "type": "number" }
        },
        "required": ["a", "b"]
      }
    }
  ],
  "ttlMs": 300000,
  "cacheScope": "public"
}
```

Priya's app reads each entry of `tools` to learn what the server offers.